Starting a delegated task from the web, or checking its progress from the Claude mobile app, is possible when Claude runs the work in the cloud. Two conditions apply: the capability is in beta, and only eligible plans have access. This is the cloud way of running Claude Cowork, which otherwise is a mode inside the Claude desktop app.